Pruning and compaction saved money only on the long run in Anthropic's issue-triage tests, which used an earlier Claude model without preserved thinking. There, pruning (the agent's own code shortening large search results) cut cost by 39%, and compaction cut it by 32%. On the 20-issue run, these two levers and context editing saved little or nothing. Context lifecycle levers pay only when a session is long enough to need them, and the prune should not be used on models with preserved thinking.